**Before and after: how long does an API-set value last in Claude Tag?**

A team that writes Claude Tag configuration through the Claude Tag API needs to know what can overwrite it. The API is open only to Claude Enterprise organizations, is in beta, and uses the beta header `experimental-claude-tag-2026-10-21`. Its read-only mode refuses a defined set of manual changes in claude.ai and Slack.

**Mode off.** Nothing the API wrote is protected. People can replace any setting and any Bundle attachment, where a Bundle is the unit that gives Claude access to things like repositories and credentials.

**Mode on.** Refused changes no longer happen, but allowed ones still do, and the API has no priority over them. The later change wins. Suppose a deployment job sets `reply_mode` on `#support` at 09:00 and a colleague picks a different reply mode at 11:00. The reply mode is an allowed manual change, so the 11:00 value is in effect.

Two areas sit outside the lock:

1. *Settings the API doesn't manage.* An organization owner can still change these, and so can other people who can save them on a channel. The job never wrote them, and read-only mode doesn't freeze them.
2. *Channel rules.* These apply a Bundle in many channels at once and aren't covered by the mode. A job that attached exactly one Bundle to `#support` can't conclude that Claude has only that Bundle's access there, because someone may have set a rule that brings in another.

| Question | Mode off | Mode on |
| --- | --- | --- |
| Can people replace any setting or Bundle attachment? | Yes | No, only through allowed changes |
| Can a later manual change replace an API-set value? | Yes | Yes, if it is an allowed change |